Day AI is described in its Claude marketplace listing on claude.com as an "AI-Native CRM", where CRM means customer relationship management software. According to the listing, Day AI transforms emails, chats and meetings into richly-structured CRM data. It then stores that data in an LLM-optimized format, meaning one suited to large language models, and the listing gives the aim of that format as "seamless and deep, relevant context retrieval."